A prompt cache read has no single price across Claude models. On Claude Fable 5.2 and Claude Fable 5.1 it costs 2.5% of the base input price. On Claude Opus 5.6, Claude Opus 5.5, Claude Sonnet 5.6 and Claude Sonnet 5.5 it costs 5%. Other models charge 10%. As an example, Claude Sonnet 5.6 has a base input price of $2 per million tokens, which puts its cache reads at $0.10 per million tokens.